The `built-in-metrics` skill is included in the LaunchDarkly plugin, which is listed in the Claude plugin marketplace. It instruments an existing codebase so that LaunchDarkly records config metrics. The metrics named in the skill's description are duration, tokens, success/error, and tool calls.